**`federated_actor` fields on AWS and Google Cloud**

`federated_actor` names the cloud caller that sent a flagged message in a Safety Cases API (beta) read, with fields that vary by platform. On Claude Platform on AWS, `provider.signed_principal` is the IAM principal's ARN, which AWS signs, and `subject` is the caller's identifier. When `subject` is a role session's ARN, the caller might have picked the session name. On Claude Models on Google Cloud (Anthropic managed), `subject` is again the caller's identifier, and `provider.project_number` is the project's number.